A property management firm plans to shut Claude off across Slack on Friday and re-approve channels the following week. Its leasing team talks to Claude daily, and regional managers use it in group direct messages.

That sequence would interrupt the leasing team. Turning Claude Tag off by default turns Claude off in channels that are in use, so the approved channels should be switched on first, each set up through the Claude Tag API with `enabled` set to `true`. Two side effects deserve a notice to staff. Claude also goes off in group direct messages, which affects the regional managers. And if the firm uses a Slack Enterprise Grid, Claude might go off in an approved channel that is shared across the Grid. The Claude Tag API is in beta for Claude Enterprise organizations only.